Mechanics at a bicycle shop look things up in a parts catalog through a C# desktop assistant. Its developer would like to hand the PDF to Claude and get back a short handle that the program can keep next to the catalog's record.

The Claude Files API provides that handle. In the Anthropic C# SDK, `client.Files.Upload` takes a `FileUploadParams` whose `File` is a `BinaryContent` carrying the stream, the file name and the content type. The call returns a `FileMetadata` object, and its `ID` property is the identifier that messages use to refer to the file.

```csharp
AnthropicClient client = new();

FileMetadata meta = await client.Files.Upload(new FileUploadParams
{
    File = new BinaryContent
    {
        Stream = File.OpenRead("doc.pdf"),
        FileName = "doc.pdf",
        ContentType = new("application/pdf"),
    },
});
Console.WriteLine(meta.ID);
```

No beta header is sent, since the API is out of beta. The project needs SDK 12.41.0 or later.